**Our role is called `anthropic-efs-ingest`. Can we re-register the same bucket after a key change?**

*The default encryption key changed on our Amazon S3 bucket for Enterprise Frontier Safeguards customer-owned storage. A colleague said you just delete the External Storage and register the bucket again. Does that work for us?*

No. A name like `anthropic-efs-ingest` means your setup has fixed role names, and for those setups you shouldn't register that same bucket a second time. Create a new bucket instead, using the file from the "Get your setup file" step.

Your colleague is describing part of the procedure for using another key with IAM roles built with your own tooling, which finishes by registering and activating the bucket again. In Enterprise Frontier Safeguards (beta) on Claude Platform, check your role names before choosing a path.